**I've been reading through the Gate expense approver in the Claude Managed Agents cookbooks, and my guess is that the agent has one tool for approving and a separate one for rejecting. Did I get that right?**

There are two custom tools, but they divide the work differently. In the "Gate, expense approver" example from Anthropic's claude-cookbooks repository, `decide()` handles every clear case, whether the answer is an approval or a rejection. The second tool, `escalate()`, takes anything ambiguous. So the split is between clear and unclear receipts rather than between yes and no. The agent checks each of the twelve sample receipts against the policy in `policy.yaml` and classifies it with one of those two tools.